**Q: I figured a 1080p frame for Zoom's virtual camera has three full-size color planes, so width × height × 3 bytes. Correct?**

That overcounts. Frames sent to the Zoom Meeting SDK virtual camera use YUV420 (I420), where only the first plane is full size. The Y plane holds luminance at full resolution, and it is followed by the U (Cb) and V (Cr) planes at half width and half height. The total is width × height × 1.5 bytes.

The Zoom plugin's Windows example in anthropics/knowledge-work-plugins works it out for 1920x1080:

- The Y plane is 1920 x 1080, or 2,073,600 bytes.
- The U plane is 960 x 540, or 518,400 bytes.
- The V plane is 960 x 540, or 518,400 bytes.

Together they make 3,110,400 bytes.